While planning a weekly digest email for IT leads at a theater-ticketing company, a developer lists two ingredients: what changed in the company's Claude setup, and links to the conversations and projects involved. She assumes that both cover the same ground.

The Compliance API on Claude Platform has two scopes of coverage. The Activity Feed, at `/v1/compliance/activities`, surfaces administrative and resource events organization-wide. The content endpoints serve Claude Enterprise data only. Those endpoints cover chats, files, projects, project attachments, and transcripts of local sessions (on users' machines) and remote sessions (in the cloud).

The "what changed" part of the digest can draw on the whole organization through the feed. The content links can point only to Claude Enterprise material. Prompt text and model responses from Claude Console or API-key workloads are not included, apart from a flagged message returned by the Safety Cases API.